Qonto's AI Lab, which built AI agents into the Qonto banking and bookkeeping app, did not expect customers to hand those agents large payments. Sophie Cornay, the lab's Business Unit Manager, said in Anthropic's case study on Qonto and Claude that the team was "quite surprised to see transfers of 100,000 euros with agents." They had thought people might start with a very low amount. Her explanation was that "when they trust, they just do it." By design, the final approval of such a transfer always stays with the customer.